A `sessionStatusLine` script in Claude Desktop on 3P (key available since 4.4212.0) names its interpreter on the `#!` line, and Claude does not check that interpreter. It therefore has to be kept out of users' reach, just like the script itself. An interpreter can also load code from the user's folders, so use a compiled program or start Python isolated, for example:

```
#!/usr/bin/python3 -I
```